A model name such as `"claude-opus-5-6"` is wrapped in a struct before it is handed to the Go SDK's beta call for creating a Claude Managed Agents agent, `client.Beta.Agents.New`. For the "GitHub Assistant" agent, the string is assigned to the struct's `ID` field and the whole struct becomes the `Model` field of `anthropic.BetaAgentNewParams`. The wrapping type is `anthropic.BetaManagedAgentsModelConfigParams`.

```go
model := anthropic.BetaManagedAgentsModelConfigParams{ID: "claude-opus-5-6"}
params := anthropic.BetaAgentNewParams{
    Name:  "GitHub Assistant",
    Model: model,
}
```